**Porting note: one field, three spellings across the Claude SDKs**

Teams that move a Claude API integration from Python to another language need to carry over the setting that stops Claude from calling several tools in a single response. That behavior, parallel tool use, is on by default, so a port that drops the setting allows multiple calls again.

The field's name follows each SDK's conventions:

| Where | Field name |
|---|---|
| Claude API JSON and the Python SDK | `disable_parallel_tool_use` |
| Java and PHP SDKs | `disableParallelToolUse` |
| C# and Go SDKs | `DisableParallelToolUse` |

Its location is the `tool_choice` object, the part of the request that controls how Claude picks tools. It is not a top-level request parameter, so look for it beside the tool choice type and not beside the model name. In JSON, a `tool_choice` value with the flag looks like this:

```json
{"type": "auto", "disable_parallel_tool_use": true}
```

Copy the type as carefully as the flag, because the type decides what the flag does:

- With `auto`, the default type, each response contains one tool call or none. A plain text answer without any call remains possible.
- With `any` or `tool`, Claude calls exactly one tool.

Confirm the target model as well. The `any` and `tool` types need a model that supports forced tool use, meaning that the request can require a tool call. Claude Opus 5 is one such model. Models without that support return a 400 error for both types, and on those models the `auto` form shown above is the one to send.